Previews, the in-progress text that event deltas provide in Claude Managed Agents (beta), have the status of a best-effort display aid. They exist so that a client can draw response text early, and they are not the record of what the agent said. That role always belongs to the buffered `agent.message` event, which is emitted once the model request completes. Handling previews is optional: a client that skips them still gets a stream that is complete and correct.